# Three permission verdicts for custom tool calls in Claude Managed Agents

In Claude Managed Agents, a custom tool is executed by client code. The session announces each call with an `agent.custom_tool_use` event, which the TypeScript SDK (`@anthropic-ai/sdk`, under the beta namespace `client.beta.sessions.events`) delivers to the client. The event carries four fields that a hand-written loop needs:

| Field | Meaning |
|---|---|
| `id` | The event ID, for example `sevt_abc123` |
| `name` | The tool being called |
| `input` | The arguments for the tool |
| `evaluated_permission` | The verdict: allow, ask or deny |

The loop switches on `evaluated_permission` to decide whether the tool runs.

**Allow.** With `"allow"`, the client runs the tool immediately using `event.name` and `event.input`. It then sends a `user.custom_tool_result` event holding the output as a text block.

**Ask.** With `"ask"`, a decision comes first. The client obtains an approval and sends `{ type: "user.tool_confirmation", tool_use_id: event.id, result: approved ? "allow" : "deny" }`. Running the tool and sending the `user.custom_tool_result` happen after that confirmation, and only when the call was approved.

**Deny.** The client has no work. It does not execute the tool and it sends no result, since the server answers a denied call itself.

Whenever a result is sent, it points back at the call through `custom_tool_use_id`, which holds the `id` of the `agent.custom_tool_use` event. Its `content` is an array of content blocks. In this snippet, `callTool(name, input)` is a function the developer writes:

```typescript
await client.beta.sessions.events.send(session.id, {
  events: [
    {
      type: "user.custom_tool_result",
      custom_tool_use_id: event.id,
      content: [{ type: "text", text: await callTool(event.name, event.input) }],
    },
  ],
});
```